Proving a claim for every integer can be easier than proving it only for the primes, provided the integer version admits a clean induction. The broader statement carries extra structure that the narrower one lacks, and this happens sometimes rather than always. The effect is called the inventor's paradox, and it is the explanation that Anthropic's math-olympiad plugin gives, in its `solver_heuristics.md` file for solver subagents, for Pólya's "generalize" move.